The `review_date` field carries the end date of a Security posture attestation on `org_security_control_attestation_updated` activities in the Activity Feed of Anthropic's Compliance API. Its value is an ISO 8601 date that names the UTC day on which the attestation is due to end. Expect the field to be absent in two cases: the attestation was cleared, or it was saved with no end date. Do not wait for an activity when that day comes, since only some arriving end dates get one.